Each run of Claude for Manufacturing's prior-model procedure (`adapt-prior-model.md`) ends with a record. It holds the prior model's reference and version, the new document's reference, each parameter as from → to, the regeneration result, both integrity lists of bodies and sketches, and the check that the prior model was untouched. `design-space-explore` writes these into its variant manifest, using `base_model` and a per-variant `document_ref`. `rfq-to-quote` path B writes them into the geometry estimate, using `base_model_ref`, `document_ref` and `document_integrity`.